Firmware for a line of smart thermostats gets checked by build scripts, and the developer wants an agent to run them in a fresh hosted container each time. His launch checklist has a blank line for whatever opt-in value the requests need.

The hosted container is a cloud environment in Claude Managed Agents: an environment with `type: cloud` that defines the sandbox where the agent runs. Cloud environments are in beta, and using them requires one beta header:

```
managed-agents-2026-04-01
```

A beta header gives access to experimental features and new model capabilities before they join the standard API. The value names Managed Agents as a whole rather than a particular model. It is the required header on the Claude API, Claude Platform on AWS, and Claude Models on Google Cloud (Anthropic managed), where cloud sandboxes are in beta on every supported model.